A personal-styling app passes outfit photos to Claude Fable 5.1 as links whose access token rotates hourly. Its developer plans a proxy to keep the links constant, fearing that a new link will invalidate Claude's earlier reasoning.

Rotation alone needs no proxy. Preserved thinking on the Claude API checks that the conversation before a replayed `thinking` block is unchanged, and for URL-sourced images and documents the check compares the bytes, not the URL string. A re-signed or rotated URL that serves the same bytes is fine.

The risk lies elsewhere. If a re-upload or recompression makes the bytes differ from the first fetch, or the block itself changes, the diagnosis is pattern `image_url_resigned`, kind `media_content_changed`. Photos discussed across turns are best sent as a `file_id` or base64 from the first request, since converting an earlier `url` block later is itself an edit.